**Last time I set up our private CA for self-hosted Claude Managed Agents on Docker Compose, I treated it as one-and-done. Does it carry over an upgrade?**

Not by itself. At each upgrade, copy `ca.pem` and repeat your `docker-compose.yml` edits before you start the new stack.

As a refresher, the setup depends on `.env`. When it already sets `SSL_CERT_FILE`, add your certificate to that file. When it doesn't:

1. Save the certificate as `ca.pem` beside `docker-compose.yml`.
2. Run `chmod go+r ca.pem`.
3. Uncomment the mount to `/etc/cma-server/ca.pem` in `docker-compose.yml`. If the `cma-server` service has its own `volumes:` list, add the mount there as well.
4. Set `SSL_CERT_FILE=/etc/cma-server/ca.pem` in `.env`.

Restart the server afterward; a restart fails a running risk detection check.